**Preflight checklist: a lead and a researcher in a `limited` environment**

Run through these items before creating a multiagent session in Claude Managed Agents (beta header `managed-agents-2026-04-01`). The code uses the Python SDK and assumes that `research_agent`, `environment` and `vault` exist. On Amazon Bedrock the `multiagent` block accepts only the `coordinator` type, so the block below is unavailable there.

**1. The lead lists its delegate.** The lead is the agent that the session runs. It may use a different model from the researcher, for example `claude-opus-5-6` over `claude-haiku-5-5`.

```python
lead_agent = client.beta.agents.create(
    name="lead",
    model="claude-opus-5-6",
    tools=[{"type": "agent_toolset_20260401"}],
    multiagent={
        "type": "multiagent_20261001",
        "subagents": {
            "type": "enabled",
            "predefined_agents": [{"type": "agent", "id": research_agent.id}],
        },
    },
)
```

**2. Every MCP server is inventoried.** Servers and tools belong to individual agent definitions, so read the lead's definition and that of each listed agent.

**3. Each host is permitted.** In a `limited` environment, a server declared by the lead, or by an agent in `subagents.predefined_agents` or `workflows.predefined_agents`, must have its host in `allowed_hosts`. One missing host makes session creation return a 400 error. Setting `allow_mcp_servers` to `true` in the environment's networking disables this check.

**4. Each server can be authenticated.** Vault credentials are session-scoped and reach all threads. Supply one for every server in the inventory.

**5. The session names the lead and the vault.**

```python
session = client.beta.sessions.create(
    agent=lead_agent.id,
    environment_id=environment.id,
    vault_ids=[vault.id],
)
```

From here the lead delegates to the researcher as needed. It can also delegate to inline agents, which are unsaved agents defined at delegation time, unless they are turned off.